**Q: I @-mention a lot of PDFs in Claude Code. Doesn't each one get stored whole in the session transcript and bloat my disk?**

That described earlier versions. An `@` mention is how you point Claude at a file in your prompt, and for PDFs the bytes used to be kept in the session transcript. Claude Code 2.1.299, released October 14, 2026, stopped keeping the bytes of @-mentioned PDFs there, which improved both memory use and disk use. If PDF-heavy sessions feel heavy on your machine, run `claude --version` and see whether you're on 2.1.299 or later.